The tone fix went in on Tuesday, but Wednesday's automated patch notes for a note-taking app still sound like the old ones. The developer double-checks the agent and finds that her edit saved correctly.

What didn't change is the scheduled deployment, the Claude Managed Agents resource (beta, header `managed-agents-2026-04-01`) that starts the agent's sessions on a cron schedule. A deployment is tied to a single version of its agent and holds on to it when the agent is edited. To bring it up to the latest version, she updates the deployment and sends the agent ID it already uses in `agent`. In Python:

```python
client.beta.deployments.update(
    deployment.id,
    agent="agent_01ghi789",
)
```

The ID is unchanged, and passing it again is what moves the deployment forward. In the C# and Go SDKs the field is spelled `Agent`.